To check a Zoom Virtual Agent integration, a developer can work through five areas in order: credentials and product access first, then browser or WebView readiness, lifecycle order, the native bridge for Android/iOS, and finally a drift check. That five-part checklist is the "Virtual Agent 5-Minute Runbook". It ships with the partner-built Zoom plugin in Anthropic's anthropics/knowledge-work-plugins repository on GitHub, at the path `partner-built/zoom-plugin/skills/virtual-agent/RUNBOOK.md`.